**Is it OK to merge "still running" and the final outcome into one block? The API took it without an error.**

The Claude API does accept it, but avoid it in this spot. The situation is that you left Claude's response out of `messages`, the last `user` message still holds the async call's first running result, and the final result has arrived. Text in that block saying the work is still running can lead Claude to call `wait` and never report the outcome. Replace the block with the new result alone, and keep what identifies the work, such as the job ID:

```json
{
  "role": "user",
  "content": [
    {
      "type": "tool_result",
      "tool_use_id": "toolu_01",
      "content": "Job 12: 227 passed, 1 failed: test_login"
    }
  ]
}
```